A course's summary, objectives, and lesson list, or the text of one item, can be retrieved by Claude from Anthropic's learning site at academy.claude.com. Full text is not available this way for quizzes or for members-only lessons. The tool that does this retrieval, one of four read-only tools in the Claude Academy connector, is `get_content`.